**Q: Anthropic's own tau2-bench numbers show the pass rate falling once caching is on. So prompt caching hurts accuracy, right?**

The data doesn't establish that. On tau2-bench retail with Claude Sonnet 5 at the default effort on the Claude API, the pass rate was 79.2% uncached and 76.0% cached, over three runs each on all 114 tasks. It's true that every cached run scored at or below every uncached run. However, the gap is under 4 tasks, and identical runs of the cached configuration ranged from 85 to 93 of 114 across days. Since the difference sits inside that run-to-run spread, the accuracy change was too small to measure at this sample size. Cost per task, meanwhile, fell 72%.